`user_message_uuid` is an optional field in the Claude Agent SDK for TypeScript that links output back to the user message that triggered it. Version 0.3.246 added it to error result messages and to the first assistant message or `stream_event` of each turn, so both a reply and a failure can be traced to their prompt. Version 0.3.260 extended it to `thinking_tokens` system messages, again as an optional field, where it ties thinking progress to the user message that triggered the turn.